A warehouse-inventory assistant writes one log line around each call to Claude. When a request is declined and the SDK quietly tries backup models, the developer wants a line for every try, so that he can follow the whole sequence during debugging. His wrapper sits outside the SDK call, and he only gets the one line.

The retries come from client-side fallback, the beta Claude Platform SDK middleware that resends a refused request to the fallback models that a developer lists. The way to watch each attempt is to add a second SDK middleware that does the logging, and the order of registration matters. A middleware registered after the fallback middleware sees every request.

He moves his logging code into an SDK middleware and registers it on the client after the fallback middleware. The log then gains an entry for the original request and for each retry.